**Claude structured outputs is still only a public beta, isn't it?**

No, it has left beta. In an update dated February 4, 2026, Anthropic said structured outputs was generally available (GA), both natively on the Claude Developer Platform and in Amazon Bedrock. The models named for GA were Claude Sonnet 4.5, Claude Opus 4.5 and Claude Haiku 4.5. Anthropic also said that GA adds support for more complex schemas. The public beta label dates from November 14, 2025, when the feature, which makes API responses match specified JSON schemas or tool definitions, first appeared for Sonnet 4.5 and Opus 4.1.